# Decision guide: removing a Claude Code plugin

How you remove a plugin in Claude Code depends on who put it there and who should lose it. Start in a session by running `/plugin uninstall`, which opens the `/plugin` panel, or run `/plugin` and press **Tab** to reach the **Installed** tab. That tab lists your plugins with enable, disable, update, and uninstall actions.

**Is the plugin shown at Managed scope?** Then your organization installed it through managed settings. The **Installed** tab won't let you uninstall it, and you can't disable or enable it there either.

**Does the repository's `.claude/settings.json` enable it?** Claude Code asks what you mean by uninstalling, whether you started from the tab or from `/plugin uninstall`:

| Choice | What Claude Code does | Pick it when |
|---|---|---|
| **Disable for me** | Writes `false` for the plugin in your `.claude/settings.local.json` and leaves it installed for the project | Only you want it off |
| **Uninstall for everyone** | Removes the plugin from the shared `.claude/settings.json` | The whole project should drop it |

**Did other plugins arrive with it?** A plugin can declare other plugins as dependencies, and Claude Code installs those automatically alongside a marketplace plugin. Uninstalling the plugin does not take them away. The auto-installed dependencies stay until you run this in your shell:

```bash
claude plugin prune
```